**Adding up what one agent task really costs in tokens**

Consider a three-request Claude agent loop that generates 5,000, 4,000 and 6,000 tokens, with tool results of 2,800 and 1,200 tokens appended in between. The task's spend is 19,000 tokens: everything generated plus the tool results. The generated portion, covering text, thinking and tool calls, comes from `usage.output_tokens` on each Messages API response (`response.usage.output_tokens` in Python). Totals gathered this way, on runs with no budget set, are the data for choosing a `task_budget`, the beta loop-wide token allowance available on models such as Claude Opus 5.6.

```python
task_total = (5000 + 4000 + 6000) + (2800 + 1200)  # 19000
```